**Five outcomes under Respond automatically**

Under **Respond automatically**, the default option for how Claude Tag participates in a channel, Claude does one of five things with each message:

1. Nothing.
2. An offer to help.
3. A short reply in a thread under the message.
4. A working session in the message's thread.
5. A hand-off to work already in progress.

Nothing is the usual outcome, especially in a channel where nobody has told Claude which kinds of messages to answer.